**Q: How does the claude-for-legal deposition skill organize topics, and why does it open with dull questions about job titles?**

Step 3 of the deposition-prep workflow, in the litigation-legal plugin of Anthropic's claude-for-legal repository, builds topics around the case theory. Each topic is something to establish or explore, and there are five groups: background, good facts, bad facts, impeachment, and the pivot fact (the fact the case turns on).

Background always comes first. It covers the witness's role, tenure, responsibilities, reporting structure, and how the witness interacted with the key players. The stated purpose is to lock in uncontroversial facts before the witness becomes defensive.